**What gets written down about each report**

Defining a report for a business owner means recording a short name the owner will recognize, how often it runs, the window each run covers, what it is compared against, and the dimension it is grouped by, if any. It also means listing the metrics, the connectors used (or "uploaded file"), and anything the owner clarified. These items map to Report name, Cadence, Period, Comparison, Grouping, Metrics, Sources and Notes, the fields of the report spec in the report-builder skill of Anthropic's Small Business plugin.